# Four mistaken assumptions about time in Claude usage reports

Developers who first call the Usage and Cost Analytics API (in beta, header `anthropic-beta: analytics-usage-cost-2026-08-24`) often carry over habits from other metrics systems. These four cause the most confusion on `GET /v1/organizations/analytics/usage` and `GET /v1/organizations/analytics/cost`.

**"Rows arrive in date order."** They arrive as a ranking. The metric named in `order_by` is compared across the full requested range, and the biggest row leads. Passing `order=asc` turns that ranking around so the smallest row leads. Chronological output requires two parameters at once: `time_bucket_width` and `order_by=time`.

**"A time series starts at the beginning of the range."** Once both parameters are set, the most recent bucket is returned first and earlier buckets follow. Add `order=asc` to begin with the oldest bucket. When several rows share a bucket, the largest of them is listed first.

**"Every request must choose a bucket size."** The `time_bucket_width` parameter can be left out. When you do send it, the allowed values are `1m`, `1h`, and `1d`. Each combination of grouped dimensions is then cut into buckets aligned to UTC, and a row's `starting_at` and `ending_at` describe that bucket's edges instead of the whole range.

**"A week of daily buckets always yields seven rows."** A bucket with no usage or cost is skipped; the API does not send a row of zeros for it. The opposite mistake is also possible: a recent bucket can be absent because its data hasn't arrived, so its absence is not proof that nothing ran.